# Four Persona Groups Compared: Framing Outputs in the Common Room Plugin

The partner-built Common Room plugin in Anthropic's knowledge-work-plugins repository includes a guide to `Me`, the Common Room object representing the signed-in user. One field in the profile that `Me` returns is the user's Persona in Common Room, with AE, SDR, CSM and Manager given as example values. The Persona sits alongside the login identifier (email or username), the full name and display name, the job title and role, and all linked profiles, of which a Salesforce user ID and a LinkedIn handle are examples.

Inferring context for reasoning from the Persona is the third of three uses that the guide lists for `Me` context. The other two are scoping queries to respect territory boundaries and personalizing outreach and briefings. For the third use, the guide assigns each group of roles a focus:

| Persona group | What outputs should focus on |
|---|---|
| AE / AM (Account Executive, Account Manager) | Pipeline, deals, expansion, close timelines |
| SDR / BDR (Sales Development Representative, Business Development Representative) | Prospecting, warm signals, first-touch outreach |
| CSM (Customer Success Manager) | Health, retention, expansion, champion engagement |
| Manager / Director / VP | Team-level trends, not individual outreach |

Expansion is the only topic that appears in two rows: it belongs to both the AE/AM focus and the CSM focus. Outreach is treated in opposite ways at two points in the table. First-touch outreach is a named priority for an SDR or BDR, whereas the Manager, Director and VP row is the only one that names an exclusion, setting individual outreach aside in favor of trends across the team.